**I've worked with production CAD for years, and my sense is that plenty of real models aren't properly parametric. Does Claude for Manufacturing treat that as common or as a rare corner case?**

It treats it as common, which matches your experience. The parametric check reference for the design-space-explore skill, part of Anthropic's Claude for Manufacturing plugin, states: "Many real production models are not properly parametric." A properly parametric model is one whose geometry regenerates when its dimensions change. The reference says this shortfall is not an edge case to handle gracefully. It calls it the single biggest practical risk in the skill and says it is worth taking at face value. The skill therefore tests each requested parameter before generating any design variants.